Kwame keeps his terminal next to the app that Claude is testing. Wondering whether Claude might capture its own conversation and react to the text there, he has been dragging the terminal to a far corner before every run.

He can stop rearranging windows. Computer use in the Claude Code CLI lets Claude see the screen through screenshots and operate apps on macOS 14 or later; it is available on Pro, Max and Ultra plans, and in public beta on Team and Enterprise. The terminal window is excluded from those screenshots. Claude never sees it, so on-screen prompts in the session can't feed back into the model.

The exclusion is a built-in guardrail that requires no configuration. When Claude has full control of the screen, the terminal remains visible to Kwame, so he can watch the session while it stays out of Claude's view.